Sofia operates an internal gateway that coding sessions call all day. She wants to know when new identity tokens are created for those sessions, and is puzzled that creations are far rarer than the calls in her gateway log.

The Compliance API type `ccr_agent_proxy_anthropic_oidc_token_minted` covers this. It records that the Claude Code agent proxy minted a short-lived identity token for an anthropic_oidc credential.

```
GET /v1/compliance/activities?activity_types[]=ccr_agent_proxy_anthropic_oidc_token_minted
```

An event is recorded per fresh token issuance. The proxy has a short-lived token cache, and a request served from it mints nothing new and is not recorded under this type. That explains the gap Sofia sees between tokens and calls. When she wants per-request detail for the traffic the credential was injected into, the agent proxy network events provide it.